**Forcing issue links on or off in Claude Code**

*My terminal handles hyperlinks fine, but Claude Code shows `owner/repo#123` as ordinary text. Can I override that?*

You can, with `FORCE_HYPERLINK`. Claude Code tries to detect whether your terminal supports hyperlinks, and when it doesn't detect support you can decide yourself. A value of `1` turns issue reference links on:

```
FORCE_HYPERLINK=1
```

A value of `0` keeps the references as plain text:

```
FORCE_HYPERLINK=0
```

Links exist only for the two-part `owner/repo#123` form, so a bare `#123` or a reference inside a code block remains unlinked. If your repository's remote is on bitbucket.org, codeberg.org, or gitea.com, Claude Code creates no issue link either.